**Service starts at 8:00, first user arrives at 8:20**

One warm-up at boot will not help this user under the default 5-minute prompt cache of the Claude Messages API, because the entry's lifetime runs out long before the first message. Keeping it available takes a repeat of the warm-up at intervals of 5 minutes or less. Order matters as well: user traffic should follow the completion of the warm-up call. The technique is cache pre-warming, done with a `max_tokens: 0` request at application start or on a schedule, and it does not bypass the TTL.